**One checkbox in a platform comparison chart**

A technical blogger is making a chart that compares AI platforms. The template has a single yes-or-no cell for zero data retention (ZDR) and another for HIPAA readiness, and he wants to fill them in for Claude Platform.

A single cell does not match how Anthropic presents this. Eligibility under ZDR and HIPAA readiness is documented feature by feature, in Anthropic's guidance on API and data retention. What is listed for one feature, say batch processing, is an answer about that feature only, and the Files API or prompt caching has to be looked up separately.

The accurate chart has a row for each Claude Platform feature that he covers, with each feature's eligibility checked individually. A developer combining several features in one product would go through them in the same way.